**Q: I've been sending requests to `claude-opus-5-6` with the Python SDK and want to try a Haiku model next. Do I have to learn a different API for that?**

No. The Claude Messages API has a single support status, "Available", and it applies to all models. Opus, Sonnet, Haiku, Fable, and Mythos models are all called through it. For a basic request, you name the model in the `model` field:

```python
import anthropic

message = anthropic.Anthropic().messages.create(
    model="claude-haiku-5-5",
    max_tokens=1024,
    messages=[{"role": "user", "content": "Name three sorting algorithms."}],
)
print(message)
```

Availability and data handling are separate questions. Every model is available through the Messages API, while its zero data retention eligibility has restrictions for a group of models called Covered Models.